Having watched a demonstration when a new model was announced, a technology reporter wants to repeat it at his own desk with the same instructions that the presenters used.

The GitHub repository anthropics/claude-code-playground, maintained by the Anthropic DevRel team, has two demo directories, and he needs the right one. `launch-demos/` holds demos shown at model launches, with the exact prompt and setup so that readers can try them themselves. That is the directory for his purpose.

The other directory, `demos/`, holds art-of-the-possible demos. Each gives the result plus the story of how it was made, rather than a template to fork. It suits someone who wants to understand how a thing was built.

Entries in both directories are provided as-is, so a demo may have broken as Claude Code, the Claude API and the models changed.